**Preserved thinking and its two conditions**

Preserved thinking on Claude Platform sets two conditions for using thinking blocks, the blocks holding Claude's reasoning, from earlier turns. The current model must be able to read them, and nothing that precedes them may have changed, meaning the system prompt, the tools and the earlier messages. On-demand compaction in the Messages API replaces earlier messages with a summary. On models with preserved thinking, thinking blocks in the turns kept after that compaction can nonetheless stay valid, under stated conditions.